`defaultView: 'speaker'` is an option for `ZoomMtg.init()`, the call that initializes Zoom Meeting SDK Web Client View before a meeting is joined. The `zoom-meeting-sdk-web-client-view` skill in the partner-built Zoom plugin recommends preferring it, with one exception: apps whose SharedArrayBuffer/gallery-view prerequisites are fully configured.

```javascript
ZoomMtg.init({
  leaveUrl: '/meeting-ended',
  defaultView: 'speaker'
});
```